**Our key service dropped at 2:00, but Claude errors began around 2:50. Same incident?**

The timestamps don't line up, and we heard nothing from Anthropic.

**Answer:** That gap fits a single incident. When a Claude Platform workspace uses a customer-managed key (CMEK), meaning an encryption key kept in your own key management service, and that service can't be reached, requests can keep succeeding for up to an hour. After that, requests to the workspace fail.

The silence is expected as well: no one is told when the service becomes unreachable. Anthropic's usual email covers a separate event, a key that's revoked or disabled. To end the failures, restore access to your key management service. Organizations get CMEK through Enterprise Data Controls or through Enterprise Frontier Safeguards, which is in beta.